**Does the `AnthropicSelfHostedEnvironmentAccess` policy on Claude Platform on AWS let its holder see what was said in a session?**

It does. That managed policy explicitly grants the `GetSession` IAM action, and `GetSession` authorizes reading a session's metadata, its events and event stream (the conversation history), its resources, and its threads, including each thread's events and stream.

Three other managed policies reach the same action by another path: `AnthropicReadOnlyAccess`, `AnthropicInferenceAccess` and `AnthropicLimitedAccess` include it through their `Get*` wildcards. All four policies therefore expose conversation history. Enumerating sessions with `GET /v1/sessions` is separate and uses `ListSessions`.